**How `tres-request-skill-update` saves feedback**

`tres-request-skill-update`, the feedback skill in the TRES Finance plugin for Claude Code, stores what the user submits by calling a TRES MCP tool named `save_ai_conversation_feedback`. The skill requires no extra configuration. It works for any user who has a TRES API token, which is the condition it states for use.